Three kinds of Claude traffic leave a furniture maker: designers chat in claude.ai, a room-planner app calls the Claude API directly, and a catalog pipeline runs on Amazon Bedrock. The developer who maintains the planner hopes that one company-wide checkpoint can approve all of it before the model answers.

Inference hooks, the Claude Enterprise feature that asks an organization's own AI security server for an allow or deny verdict before inference, fits only the first kind. Claude Platform organizations, meaning API access through the Platform, are out of scope, so the planner's calls never reach the server. Inference hooks aren't available on Amazon Bedrock either, and moving the pipeline to Google Cloud wouldn't help, because they aren't offered there. The developer plans the hook around the designers' conversations in the Claude Enterprise organization and treats the planner and the pipeline as uncovered.